**Q: We run Claude on Amazon Bedrock. I assumed the trick of reminding a silent agent to send progress updates was limited to Anthropic's own API. Can we use it?**

You can. The pattern, which counts silent tool-calling steps and then asks Claude for an update through a turn-scoped system message (an instruction lasting until the next user message), is in beta on all of these:

- Claude API
- Amazon Bedrock
- Amazon Bedrock (bedrock-runtime)
- Claude Platform on AWS
- Claude Models on Google Cloud (Anthropic managed)
- Claude Models on Google Cloud (Google managed)
- Microsoft Foundry

Its beta identifier is `thinking-display-updates-2026-08-18`. With Amazon Bedrock's bedrock-runtime, place that value in the `anthropic_beta` array of the request body.